Mei has built a container image and stored her certificates in Kubernetes Secrets. Now she needs to tell the process inside the container where its key and certificates live and which ports to open.

The Claude Code self-hosted Agent Proxy, which runners and their sessions go through, takes these settings from environment variables. The example Deployment sets six: the Agent Proxy key file, the interception certificate authority (CA) file, the TLS certificate, the TLS key, the listener address for runners, and the health listener address.

```yaml
env:
  - name: SELF_HOSTED_AGENT_PROXY_KEY_FILE
    value: /etc/agent-proxy-key/agent-proxy-key
  - name: SELF_HOSTED_AGENT_PROXY_CA_FILE
    value: /etc/agent-proxy-tls/interception-ca.pem
  - name: SELF_HOSTED_AGENT_PROXY_TLS_CERT_FILE
    value: /etc/agent-proxy-tls/tls.crt
  - name: SELF_HOSTED_AGENT_PROXY_TLS_KEY_FILE
    value: /etc/agent-proxy-tls/tls.key
  - name: SELF_HOSTED_AGENT_PROXY_LISTEN_ADDR
    value: ":8443"
  - name: SELF_HOSTED_AGENT_PROXY_HEALTH_ADDR
    value: ":8081"
```

The file paths match where the example mounts its Secret volumes, `/etc/agent-proxy-key` and `/etc/agent-proxy-tls`. Mei's runners connect on 8443, and the readiness probe uses 8081.